**Retrieved my session and the outcome says `evaluating`. Is that final?**

Python SDK, Claude Managed Agents, checked from a cron job.

**Answer:** No. Until an evaluation completes, `result` reports `pending`, `running` or `evaluating`, so check again later. Your job is using one of two ways to follow an outcome (a rubric-graded goal, in beta): polling `GET /v1/sessions/{session_id}` and reading `outcome_evaluations[].result`. In Python, given an `Anthropic` client and an existing `session`:

```python
session = client.beta.sessions.retrieve(session.id)

for outcome in session.outcome_evaluations:
    print(f"{outcome.outcome_id}: {outcome.result}")
    # outc_01a...: satisfied
```

The other way is to listen on the session's event stream for `span.outcome_evaluation_end`.